A remote MCP server can work with no sign-in and still lack the connected mark on claude.ai. In that state its tools, as a claude.ai connector, are not loaded into Claude Code. The remedy is to register the server directly in your Claude Code configuration through `--transport http`. You learn about this state when `claude mcp add --web` ends with a message containing `works without a sign-in, but claude.ai hasn't marked it as connected`.